**What `messages/batches/retrieve` reports**

`messages/batches/retrieve` is the programmatic way to inspect a running batch in Claude's Message Batches API. The batch it returns has `processing_status`, the current stage, and `request_counts`, an object that counts requests still processing along with requests of each result type (`succeeded`, `errored`, `canceled`, `expired`). The other way to monitor a batch is the Console page at https://platform.claude.com/workspaces/default/messages/batches. In the Python SDK:

```python
import anthropic

client = anthropic.Anthropic()
message_batch = client.messages.batches.retrieve("msgbatch_01HkcTjaV5uDC8jWR4ZsDV8d")
print(message_batch.processing_status)
print(message_batch.request_counts)
```